**Q: My Claude Security run in GitHub Actions failed and I can't tell why. Where do I look, and is there a deeper log?**

Start with three places: the run's error annotations, the job summary and the failed step's log. If none gives a reason, the Claude Security action keeps a record of the session at `${{ runner.temp }}/claude-execution-output.json`. Upload that file as an artifact in a last step under `if: always()`.

Handle this carefully. Upload the record, or turn on step debug logging, only in a private test repository. The record can hold a credential from your code, so do not print it, and delete it once you have finished using it.